`onLayoutNotification` and `WM_SIZE` are the two events that trigger a re-layout of video elements in the Zoom plugin's Custom UI example for the Zoom Meeting SDK on Windows, found in Anthropic's knowledge-work-plugins repository. The example's `LayoutVideoElements()` function first resizes the video container so it fills the window, and afterwards calls `SetPos` on each element. Its opening step is:

```cpp
RECT clientRect;
::GetClientRect(hMyWindow, &clientRect);

// Resize container to fill window
pVideoContainer->Resize(clientRect);
```